**Q: I was about to write custom logic so that a search needs approval first. Does Claude Managed Agents already have something for this?**

It does: permission policies. They are the Claude Managed Agents feature for requiring approval before an agent searches the web or fetches a page, the actions performed by the `web_search` and `web_fetch` tools.

Approval is a different control from the server-wide `web_tools` settings on a self-hosted server. Those settings restrict domains or cap the tokens read per page, and domain lists don't stop queries from reaching the search service. For approval ahead of a search or fetch, use a permission policy.